To debug a budget script for a hotel chain on Claude Enterprise, a developer wants to replay its call by hand with cURL and see the raw response listing employees' Claude caps. The Python version never mentioned any headers, so it is unclear what the hand-written request must carry.

A cURL request to the Spend Limits API needs two headers. The Enterprise Admin API key goes in `x-api-key`, and `anthropic-version` goes alongside it. For a read such as `GET /v1/organizations/spend_limits/effective`, the key must have the `read:spend_limits` scope.

The Python script never set `anthropic-version` because the SDK sends it automatically. The `ant` CLI does the same, which makes `ant beta:organization:spend-limits` another way to work from a terminal without adding that header manually. The Spend Limits API serves Claude Enterprise organizations only.